The `mcp_servers` array on a Claude Managed Agents agent declares each MCP server with three fields only: `{type, name, url}`. It carries no authentication. Credentials for those servers are kept in vaults, a separate resource for secrets, and are created with the SDK's beta method `client.beta.vaults.credentials.create`. A session gains access to them when the vaults are attached through `vault_ids`. For OAuth credentials, Anthropic refreshes the tokens automatically using the refresh token stored with the credential.